# Rendering Video with the Zoom Video SDK Canvas API on Windows

Anthropic's knowledge-work-plugins repository on GitHub contains a partner-built Zoom plugin under `partner-built/zoom-plugin`, a Claude plugin for planning, building and debugging Zoom integrations. Among its Windows Video SDK materials is an example file, `video-rendering.md`, which provides C++ code for subscribing to video and displaying it through the Canvas API.

The Canvas API is the part of the Zoom Video SDK that lets the SDK render video directly to an application's window. The Zoom plugin's example describes it as the recommended approach for standard video applications.

The example organizes video subscription around three SDK callbacks, each with its own job:

- `onSessionJoin` is where the application subscribes to its own user's video, called self video.
- `onUserVideoStatusChanged` is where it subscribes to a remote user's video, once that video is on.
- `onUserLeave` is where it unsubscribes and cleans up.

One callback is left out of that list, `onUserJoin`, and the example's critical rule explains why. Remote video should be subscribed in `onUserVideoStatusChanged` and not in `onUserJoin`, because a user's video may not be ready yet at the moment that user joins.

Since self video has its own place in the flow, the status-change handler leaves the local user alone. It fetches that user with `g_sdk->getSessionInfo()->getMyself()`, walks the `IVideoSDKVector<IZoomVideoSDKUser*>` list with `GetCount()` and `GetItem(i)`, and passes over the matching entry:

```cpp
IZoomVideoSDKUser* myself = g_sdk->getSessionInfo()->getMyself();

for (int i = 0; i < userList->GetCount(); i++) {
    IZoomVideoSDKUser* user = userList->GetItem(i);

    // Skip self (handled separately)
    if (user == myself) continue;
```